**Provenance on generated graphics with no extra code**

A newsroom tool has Claude draw data graphics for articles, and editors want each image to say where it came from. The developer is planning a script that stamps origin details into every download.

On the Claude API, that marking already happens. Supported image, video, and audio files that Claude produces in the code execution tool's sandbox carry C2PA Content Credentials when they are downloaded through the Files API. A Content Credential is a cryptographically signed manifest embedded in the file's metadata, and this one names Anthropic as the issuer.

Nothing has to be switched on: requests and response handling stay as they are. A PNG chart fetched with the usual Python SDK calls arrives signed:

```python
file_metadata = client.files.retrieve_metadata(file_id)
file_content = client.files.download(file_id)
file_content.write_to_file(file_metadata.filename)
```

Here `file_id` is the ID reported in the code execution tool result.